A task on the Claude API that uses more model than it requires may finish sooner on another one, but that outcome isn't guaranteed, since model speed and task speed are different things. Switching also counts as a migration. The way to find out is to vary both the model and the effort level across runs of the project's quality eval. This combined sweep pairs two latency levers, model selection and effort.